Backend developer Callum connected an MCP server to Claude Code and gave it a familiar-sounding name in his configuration. On Claude Code 2.1.282, its tools ran as before, yet its skills and prompts were missing from the lists.

The server's configured name was the reason. Claude Code 2.1.282 changed MCP servers configured under the name `anthropic-skills` or `claude-ai` to list no skills or prompts, while their tools still worked. The fix given for that release is to rename the server in the MCP configuration, which lists the skills and prompts again.

Callum's options depend on the name he chose. Claude Code 2.1.283 reverted the reservation of `claude-ai`, so skills and prompts from a server with that name load again once he upgrades. The revert did not include `anthropic-skills`, so for that name he renames the server.